Jobs at a 3D-printing shop take hours, so the shop's software answers Claude's print-job tool calls with `status: "running"`. The developer set aggressive trimming rules and is puzzled that these old calls are still in the prompt, even though newer stock lookups have been dropped.

```python
{
    "type": "clear_tool_uses_20250919",
    "trigger": {"type": "input_tokens", "value": 30000},
    "keep": {"type": "tool_uses", "value": 3},
    "clear_tool_inputs": True,
}
```

Tightening these values will not change the outcome. In the Claude API's context editing beta (header `context-management-2025-06-27`), the tool result clearing strategy `clear_tool_uses_20250919` has five options: `trigger`, `keep`, `clear_at_least`, `exclude_tools` and `clear_tool_inputs`. None of them clears a tool call that the application answered with `status: "running"`, and none clears the results of such a call. The developer should count those print jobs as occupying context when choosing thresholds.